A tenfold increase since October 2025 is the growth Anthropic reported in the number of enterprises using Claude in Japan; the figure covers Japan alone. Anthropic paired it with the statement that some of the most sophisticated Claude deployments had come from partners in Japan and Korea. Both claims appeared when Anthropic introduced its reseller program for the Claude Partner Network in those two countries.